**Lecture notes: one request in, one result out in Claude batch processing**

The counting rule for Claude batch processing is simple. You submit many Messages API requests, Claude Platform runs them asynchronously, and each request yields exactly one result. Submit 200 requests and you get 200 results, even if a safety classifier declined some of them.

**Where a declined request goes.** It doesn't disappear from the output, and it isn't labeled as a failure. Its result type is `succeeded`, and the message inside has the stop reason `refusal`. A program that only tallies result types therefore can't tell an answered request from a refused one. It has to read `stop_reason` as well.

**Who handles it next.** Server-side fallback would mean the platform itself passing a refused request to another model. Batches have no such mechanism, so that job belongs to the developer's code.

**The recovery sequence.**

1. Let the first batch end.
2. Go through its results and collect the refusals.
3. Submit those requests to a different model as a second batch.

**Models covered.** Anthropic lists twelve supported models for retrying refused batch requests:

- Claude Fable: `claude-fable-5`, `claude-fable-5-1`, `claude-fable-5-2`
- Claude Mythos: `claude-mythos-5`, `claude-mythos-5-1`, `claude-mythos-5-2`
- Claude Opus: `claude-opus-5`, `claude-opus-5-5`, `claude-opus-5-6`
- Claude Sonnet: `claude-sonnet-5-5`, `claude-sonnet-5-6`
- Claude Haiku: `claude-haiku-5-5`

**Discussion question.** A batch of 200 requests on `claude-opus-5-5` reports 200 `succeeded` results. How many requests were answered? The count alone can't say, since any of those results might carry the stop reason `refusal`.